**I've been reading through the mods folder in the anthropics/claude-code repository, and I'm curious: what would I have to touch to give the hipaa-default mod another rule?**

Three places change when a rule is added to `hipaa-default`, the mod built into Claude Code for organizations under HIPAA. First, the rule gets one file under `hooks/rules/`, next to existing ones such as `blocked-tool.ts`, `unread-ceiling.ts` and `direct-call.ts`. Second, `hooks/register.ts` gets one hook with its `.catch`; in this mod, where a hook fails, its `.catch` refuses and passes the same callers. Third, the rules table in the mod's README, `mods/hipaa-default/README.md`, gets one row, with the columns Rule, Event and What it holds.